Session transcripts returned by Anthropic's Compliance API contain three things only: user prompts, assistant responses, and tool activity. Thinking blocks are omitted, and so are images and other binary content. In transcripts of local sessions, which run on users' machines, a placeholder `text` block marks the spot where binary content was removed.